**How members learn that their connector request was denied**

A member of a Claude Enterprise organization who asked for a directory connector finds out about an API denial in claude.ai, which shows the outcome. No email is sent. This is how a denial works when an administrator calls the Deny Connector Request endpoint (`POST /v1/organizations/connector_requests/{directory_connector_id}/deny`) of the Claude API's beta Connectors API. The call needs `anthropic-beta: ce-connectors-2026-09-16`, and it cannot be made by Claude Platform (Claude Console) organizations or by organizations that have HIPAA readiness enabled.